New to the team at a laundromat payments company, a developer inherits the deployment that links Claude to the machine-status service. A teammate mentions "the server cert", and she can't tell which piece of software it belongs to or whether she is expected to renew it.

In an MCP tunnel in Claude Enterprise, the server certificate is the one for the proxy of the tunnel stack, the software deployed for the tunnel. Who issues and renews it depends on the certificate option chosen for the install:

| Option | Who issues and renews the server certificate |
| --- | --- |
| Setup token | The stack's setup component |
| Your own CA (certificate authority) | The stack's setup component |
| Your own server certificate | You |

Her first task is to learn which option the install uses. If it is the third, checking and renewing the proxy's certificate now falls to her team.